# Anatomy of a Built Skill in the Small Business Plugin

Anthropic's Small Business plugin, kept in the GitHub repository anthropics/knowledge-work-plugins, includes a build-agent skill that creates new skills. Its reference file, `small-business/skills/build-agent/reference/skill_authoring.md`, fixes the structure those new skills must have so that they work like the rest of the plugin.

## Files

```
skills/<name>/
  SKILL.md              required — frontmatter plus numbered steps
  reference/            optional — detail that loads on demand
    <topic>.md
```

A `tests/` directory is left out. The plugin does not use one, and linking to a directory that does not exist creates a broken reference.

## Frontmatter

Frontmatter is the YAML block at the top of `SKILL.md`.

```yaml
---
name: <matches the folder exactly — lowercase, hyphens, no underscores>
description: >
  <What it does, then when to trigger it. Third person. One paragraph.>
allowed-tools: Read, WebFetch
---
```

Seven fields are listed as safe: `name`, `description`, `allowed-tools`, `license`, `metadata`, `compatibility` and `version`. Adding any other field risks rejection by the parser.

The `allowed-tools` field pre-approves tools; it does not give the skill any new ones. An author declares only the tools that the steps use. The value shown above suits a skill that reads files and fetches pages, and `Bash` never belongs on a skill that runs no shell command.

## Body

Below the frontmatter come a title, one or two lines on what the skill is for and why it matters, and numbered sections headed in the form "Step 1 — verb phrase". A "What not to do" section and a "Reference files" list close the file. The body stays under about 125 lines. Longer material moves into `reference/`, whose files are loaded only when needed.